**My tech lead wants a justification before I bypass the Claude SDK tool runner. Apart from approvals, what counts as a legitimate reason?**

Wanting to own the entire loop is legitimate in three kinds of cases:

- **Control the runner doesn't expose:** a custom transport, request shapes the SDK cannot build, or per-token streaming on an SDK whose runner doesn't support it.
- **The beta dependency:** the tool runner is in beta, and you may prefer not to take that on.
- **Control flow that doesn't fit per-turn hooks:** for instance, interleaving unrelated work in the middle of the loop.

Custom logging and conditional execution also point to a manual loop. Intercepting tool errors or modifying tool results won't convince your lead, since the runner handles both.